A plugin in anthropics/knowledge-work-plugins is a bundle for one specific job function, made up of skills, connectors, slash commands and sub-agents. Anthropic says that out of the box each plugin gives Claude a strong starting point for helping anyone in that role. It adds that "The real power comes when you customize them for your company", meaning the company's own tools, terminology and processes.